**Q: There are messages in my Compliance API local session transcript that neither the user nor Claude seems to have written. What are these?**

If their `provenance.type` is `synthetic_marker`, the endpoint generated them. GET `/v1/compliance/apps/sessions/local/{local_session_id}/messages` inserts marker messages that neither party sent during the session, and each marker's text names its cause:

- The prompt history diverged from what was captured.
- The request's `system` field was present but is not shown.
- Earlier turns that a request re-sent as history were withheld because they cannot be dated against the child organization's data-retention period (only for organizations with a finite retention period).

A marker reporting a mismatch with captured history can result from normal request or client processing, not only client modification.